**Q: Our wrapper sends null for every override it doesn't care about, and creating a Claude Managed Agents session now fails with `agent_model_required`. Why?**

Your wrapper is asking to clear the model. Within an `agent_with_overrides` object, the per-session override form of `agent` in Claude Managed Agents (beta), `null` means "run with this field cleared." A session always needs a model, so `model` is never clearable, and setting it to `null` returns a 400 `agent_model_required` error.

Have the wrapper omit the `model` key when the session should inherit the agent's model, or supply a real value such as `{"id": "claude-sonnet-5-6"}`. Check the other fields too: a `null` sent for `system` or `skills` is accepted and removes the agent's value for that session.